`~/.claude/settings.json` (user settings) and `.claude/settings.local.json` (project local settings) hold your personal Claude Code configuration, and neither is read in the environment of a cloud session. Both files remain on your own machine. A cloud session works from a fresh clone of the repository, and the local file isn't part of that clone. A preference saved only in one of these two files won't reach the cloud session.